No system of record receives a write when Claude suggests moving a job in a plant's daily report. The suggestion is a draft addressed to the scheduler, and it is not applied anywhere. Reporting, pricing and proposing are the stated extent of the work. These limits describe the daily-production-report skill and its reschedule proposal, found in Anthropic's Claude for Manufacturing plugin.